**Q: Faster tokens are the only real way to speed up a Claude API job, right? Everything else is fixed.**

No, faster output is one of five ways. A task's wall-clock time breaks down approximately as:

> task time = calls × time to first token + output tokens ÷ output speed + everything else

Each term gives you something to change:

1. Make fewer calls.
2. Shorten time to first token, the delay before a response starts.
3. Produce fewer output tokens, counting thinking whether or not it is displayed.
4. Get faster output, meaning more tokens per second.
5. Spend less time outside the model, in tools, queues, the network and your own code.

The equation is approximate, so time each change on your own workload.